**Q: We have several researchers and everyone's findings docs look different. How do we get consistency when we all use Claude Cowork?**

Share one custom skill across the team. Suppose you've saved your interview synthesis task as a skill named `/interview-findings` after telling Claude your rules. That skill now holds your taxonomy and your quote format, and both go with it when you share it with teammates. Two groups see the effect. Researchers all cluster observations the same way, since they're running the same skill. PMs receive a findings doc in a consistent form regardless of which researcher ran the study.